**Why Wondr Health began its AI coaching work with onboarding**

Wondr Health, a digital health startup in North America, runs a behavior-based weight management program that employees receive through their employer-sponsored benefits plans. A structured curriculum, human coaches and accountability tools make up the program, and its results rest on the coaching relationships that guide each participant.

When the company set out to serve more people, it started at the beginning of the program. Participants who don't find their footing early can drop off before the program has a chance to work. That outcome costs the participant in health, costs the employer that pays for the benefit, and hurts Wondr's retention. Coaches were also stretched thin. They fielded a high volume of repetitive questions and had to analyze data across several systems to understand one participant's situation.

A further signal came from the Zendesk bot that Wondr already operated. Participants were using it to ask, anonymously, questions they wouldn't put to a human, which suggested an opening for an AI coach.

Wondr's answer was Wonda, an AI-powered coaching layer built with the AI-native engineering firm Blank Metal over a three-sprint engagement. Wonda is powered by Claude through Amazon Bedrock and extends Wondr's human coaches rather than replacing them. Anthropic's case study of Wondr Health reports that onboarding, which historically took a human coach 30 to 60 minutes, became a 10-minute guided conversation, without shortening the coaching relationship it leads into. When the case study was written, this first phase had been built and tested and was heading into a beta rollout.